**The `container` parameter for custom skills**

`container` is the parameter of `client.beta.messages.create` in the Anthropic Python SDK that attaches a custom skill to a message request. It holds a `skills` list. The entry for a skill you uploaded has three keys: `type` set to `"custom"`, `skill_id` set to the `id` of the object that `client.skills.create` returned, and `version` set to `"latest"`. This shape comes from the Claude Cookbook custom Skills tutorial published October 15, 2025.

```python
response = client.beta.messages.create(
    container={
        "skills": [{
            "type": "custom",
            "skill_id": skill.id,
            "version": "latest"
        }]
    },
    # ... rest of message parameters
)
```